**Required egress for a standard install with Anthropic connections off**

Two destinations stay required on a Claude Desktop on third-party (3P) device that used the standard installer and has all six Anthropic connections disabled (crash reporting, product analytics, non-essential services, auto-updates, model catalog, Web Fetch domain check). One is the inference provider. The other is the host from which the app gets the VM workspace bundle and Claude CLI binary when a session starts, which is the Anthropic-operated `downloads.claude.ai`. Using the Enterprise Admin Console or an optional feature such as SSH remote sessions adds further connections.